**Comparing the four sample replies in is-this-a-problem**

Anthropic's claude-for-legal repository contains a product-legal plugin whose is-this-a-problem skill triages quick legal questions from product managers. The skill includes four sample replies, which differ in verdict and in what they ask for next.

| Request | Verdict | Condition or reason | Follow-up |
|---|---|---|---|
| Adding an analytics event | ✅ Fine | An FYI as long as existing privacy policy categories cover it, and this one is covered | None |
| New data collection for a category | ⚠️ Needs a PIA | The collection is new | Usually a day; offers to kick it off |
| Adding an LLM to a workflow | ⚠️ Needs an AI governance triage | The use case must be checked against the registry and an AIA confirmed done before it ships | A day; offers to run `/ai-governance-legal:use-case-triage` |
| "train on customer data" | 🛑 Hold | It "triggers a bunch of things" | Pull the customer agreement's data-use terms before anyone promises this to the customer |

A PIA is a privacy impact assessment. An AIA is the requirement that, according to the skill, a new AI use case may trigger.

Both ⚠️ samples state a duration and offer to start the work, and the LLM sample names the exact command it would run. The 🛑 sample asks what the customer agreement said about data use.

All four follow the skill's tone rule: fast, direct and helpful, since a product manager asking a quick question does not want a lecture. The analytics reply says "Fine" and does not list the checks behind it, as the skill advises: "don't list the seven things you checked." The other three say what is not fine and what to do. The skill wants Claude to act as the lawyer people want to ask rather than the one they route around.